**Glossary: five terms for Claude Managed Agents client code**

**Orchestrator.** Your process that reads a session's SSE (server-sent events) stream. It is a client, not a server. It holds the stream open with your Anthropic API key and sends events back through `events.send()` under that same key, so running tools on your host involves no public endpoint and no unauthenticated listener.

**Host-side custom tool.** A tool declared on the agent template with `type: 'custom'`, a `name` and an `input_schema`, and with no credentials attached. When the agent emits an allowed `agent.custom_tool_use` event, the orchestrator performs the authenticated call using credentials of its own and answers with `user.custom_tool_result`. The key never reaches the container where the agent works.

**Vault `environment_variable` credential.** A way to give an agent in a cloud environment access to a secret-protected API or CLI. Self-hosted sandboxes do not yet support it.

**Placeholder.** The opaque value that the agent's shell sees in place of a secret held in a vault `environment_variable` credential. The real value is substituted at egress, when the request leaves the environment. A client program that checks the credential's format locally may refuse the placeholder, and a host-side custom tool is the alternative in that case.

**Session-scoped copy.** The duplicate of an uploaded file that Managed Agents makes when a session is created with that file as a resource. It is garbage-collected together with the session. The original upload has a separate lifetime and remains until you remove it, which in the TypeScript SDK is `files.delete(uploaded.id)`, where `uploaded.id` is the ID that the upload call returned.